**20 by default, 1,000 at most**

Twenty files is the page size that a Claude Files API list request gets by default, and a thousand is the ceiling. A job that audits 2,500 uploads would therefore need 125 requests at the default size, but only three at the maximum. Whatever the size, the most recently uploaded files come first. The parameter that moves the page size between the default and the 1,000 maximum, or below the default, is `limit`.